**I changed the system prompt options through `applyFlagSettings()`. No error came back, so I assumed it worked, but Claude is still following the original prompt.**

A successful call doesn't mean the change applied. In the TypeScript Agent SDK, the `Query` method `applyFlagSettings()` updates settings on a running session in streaming input mode, but only some keys take effect mid-session, and the system prompt options are not among them. They are resolved once at startup, so the running session keeps the original value even though the call succeeds.

To change the system prompt options, start a new session with the values you want. This differs from keys such as `model`, which applies during the current turn, or `hooks`, which applies on the next turn.